**Is it true the decision-tree phase in the Bio-Research plugin's problem-selection workflow skips the big literature search?**

Yes, with one condition. Decision Tree Planning is Phase 6 of the Skill 9 Meta-Framework in the scientific-problem-selection skill. It uses Skill 5 and takes about 2 days. It has no major literature search unless you identify specific decision points that need technical information. The work itself is mapping the project's decision tree, identifying the major branch points, setting criteria for each decision, establishing a Level 1 / Level 2 rhythm, and creating protocols for getting unstuck. The phase produces a Decision Tree Map of 1-2 pages.